**Finding history edits that invalidate Claude Fable 5.2 thinking blocks**

Editing earlier turns breaks thinking blocks on Claude Fable 5.2, and by default the request fails with a 400 error. If your application assembles the `messages` array on its own, you can locate those edits ahead of production. Send a test session to `claude-fable-5-2` with the `thinking-binding-controls-2026-08-01` beta header, and set `prefix_mismatch_behavior: "drop_block"` so affected blocks are dropped and the session continues. Record `input_transformations`. The items to fix are all the entries marked `prefix_binding_mismatch`.